Tines 3B, the Claude-powered enterprise AI platform, lets teams turn ideas into useful applications, agents and workflows with Claude, according to its listing on the Claude Marketplace. The listing, which files this capability under the label "Build with AI," says that teams can do so without needing to assemble and manage the underlying infrastructure.